**The `/desktop` command in Claude Code**

`/desktop` is typed in a Claude Code terminal session to move that session into the Claude Desktop app.

```text
/desktop
```

What happens next depends on the sign-in. With a Claude subscription, Claude Code saves the session, opens it in the desktop app, and exits. With a Claude Console account or an API key, Claude Code asks what to open in the app, such as a copy of the session or a new session. Platform, version, and provider limits apply; the command isn't available on a third-party provider or in a Claude apps gateway session.